To read a Code Artifact's content as it currently stands, a client of the Claude Compliance API needs only the Artifact's `artifact_id`. The content comes back as a streamed response body, sent chunk by chunk without a `Content-Length`, so the client cannot learn the total size from that header. The request that does this is:

```
GET /v1/compliance/apps/code/artifacts/{artifact_id}/content
```

Among the Compliance API's Apps endpoints, this call is named "Download Code Artifact Content".